Investigational New Drug (IND) requirements under 21 CFR 312, as the Section 10.6 guidance of Anthropic's clinical-trial-protocol skill states them, begin with a submission to FDA. The review lasts 30 days, and the study may proceed if there is no hold. Institutional review board (IRB) approval and informed consent under 21 CFR 50 are also required. Safety reports are due in 15 days for unexpected related serious adverse events (SAEs) and in 7 days for fatal or life-threatening ones. Annual reports cover safety, progress, amendments and Investigator's Brochure (IB) updates.